**scANVI: poor label transfer**

scANVI is the scvi-tools model that uses cell type labels and can be built from a trained scVI model. For poor label transfer, the scvi-tools troubleshooting guide in Anthropic's Bio-Research plugin (anthropics/knowledge-work-plugins) recommends checking the label distribution, marking low-confidence cells (`prediction_score` below 0.5) as "Unknown", and training scVI longer before creating scANVI.

```python
print(adata.obs['cell_type'].value_counts())

adata.obs.loc[adata.obs['prediction_score'] < 0.5, 'cell_type'] = 'Unknown'

scvi_model.train(max_epochs=300)
scanvi_model = scvi.model.SCANVI.from_scvi_model(scvi_model, labels_key="cell_type")
scanvi_model.train(max_epochs=100)
```